`/mcp` in an interactive Claude Code session is the way to retry a plugin's skipped stdio MCP server for `claude -p` runs before the 15-minute cached failure lapses. The interactive session has to load the same plugin, on the same machine, under the same operating system account and with the same `CLAUDE_CONFIG_DIR` value as your runs. Reconnect the server there. Once that connection succeeds, Claude Code tries the server in your next `claude -p` run.